**I sell through a Horoshop store. Is there something for Claude that would let me run it by chatting instead of clicking around?**

Yes. Store Manager for Horoshop by MakeBox is a plugin listed in the Claude marketplace, and its listing says it lets a seller manage their Horoshop (Хорошоп) online store from chat. The listing names areas such as orders, payments, products, prices, stock and sales reports as things you can handle that way. It also states the condition under which edits happen: "You approve every change." In practice, by the listing's account, a price update or an order marked as paid goes through only after you, the seller, have approved it.